**Is it true that most of Doctolib's tech and product people use Claude daily?**

That matches what Anthropic's case study of Doctolib reports. At the time of the case study, about 90% of Doctolib's roughly 900 tech and product staff used Claude every day. Both numbers are approximate, and the group they describe is tech and product staff together, which is not limited to engineers. Within Doctolib engineering specifically, Claude Code remained the most-used AI tool. This level of use followed a pilot with 30 engineers and a rollout of Claude Code to the whole development team.